**When the Claude Console login link never shows up**

You entered your email address at the Claude Console, asked for a login link, and nothing has reached your inbox. The message may be sitting in a spam or junk folder, or among your server's quarantined emails, so look in those places. Waiting a few minutes and then attempting the login again is another step to take. The domain to search for, and to add to the whitelist in your email settings, is @mail.anthropic.com.